# Questions about switching off Claude Code Review and stopping its charges

**Where are the off controls?**
They are in **Organization settings > Claude Ship** on claude.ai, where an Owner or Claude Ship admin manages Code Review, the feature that has Claude review pull requests. The page can turn reviews off at three scopes: a single repository, a whole GitHub organization, or everything. It can also remove a repository from the list.

**How do I turn it all off at once?**
Turn off the switch under **Review**.

**Will I have to add my repositories again if I come back?**
No. The repository list is kept when that switch is off, so you can turn the switch on again later.

**Does turning off the switch guarantee no more billed reviews?**
It doesn't. A Claude Approvals policy, which a repository holds as a policy file, can start billed reviews while the switch under **Review** is off. The same is true when only one repository's **Code review** switch is off.

**How do I stop the reviews that an Approvals policy starts?**
There are two ways. Change the policy, or turn off Approvals.

**Are those reviews capped?**
Code Review's spend limit applies to them.

**What should an admin pausing all reviews do, in order?**
Suppose a team wants no reviews during a quiet month. The admin turns off the switch under **Review**, then deals with any Claude Approvals policy by changing it or turning off Approvals. When work resumes, turning the switch back on brings Code Review back with the repository list in place.